Files named "agreement-final.pdf", "agreement-v2.pdf" and "agreement-markup.pdf" say nothing about sequence, which is one of three cases where Claude should ask the user to confirm the order. The others are dates missing from both filenames and headers, and two documents that look like the same amendment version. In most uploads, titles such as "Second Amendment" or "Addendum A", or visible dates, settle the order without a question. This rule for direct uploads comes from the amendment-history skill in the commercial-legal plugin of Anthropic's claude-for-legal repository.